To see their five most recent Claude conversations while working in another Mac app, a user can double-tap Option (the default shortcut, once enabled) to open Claude Desktop's text box for quick entry, which needs macOS 12 or later. The control in that box that displays the five conversations is labeled "New chat."